Claude Academy's course "Building with the Claude API" advises matching how carefully something is verified to the cost of being wrong. The setup of its MCP (Model Context Protocol) chatbot project illustrates the comparison. If the setup is broken, every later lesson built on top of it suffers. Checking it costs only two questions at the chat prompt: one that can be verified on sight, like "what's 1+1?", and one about the documents, like "what do the documents say?".